**Q: I'm new to Zoom Phone and need to read and change the IVR on an auto receptionist through the API. Which OAuth scopes do I ask for?**

Two scopes cover it, both on the `auto_receptionist_ivr` resource. The granular OAuth scopes reference in the partner-built Zoom plugin (GitHub repository anthropics/knowledge-work-plugins) lists two endpoints in its IVR group. "Get auto receptionist IVR" needs `phone:read:auto_receptionist_ivr:admin` or `phone:read:auto_receptionist_ivr:master`. "Update auto receptionist IVR" needs `phone:update:auto_receptionist_ivr:admin` or `phone:update:auto_receptionist_ivr:master`. Since you want to fetch the IVR and then change it, request one read scope and one update scope. The change uses the `update` action, and both scopes are listed only with a suffix.